**A checksummed, digest-pinned controller install**

A manifest whose SHA-256 differs from the recorded value never gets applied when the Agent Sandbox controller is installed by script for Claude Managed Agents sandboxes on a non-GKE cluster. One that matches is applied with a digest pinning the controller image, followed by a wait of at most three minutes for startup. The machine must have `curl`, `kubectl`, `tr`, `awk` and `mktemp`, plus `shasum` or `sha256sum`. The script with this behavior is `install-agent-sandbox.sh` in anthropics/anthropic-cli.